# Questions about usage tracking with `get_context_usage()` in the Python Agent SDK

`ClaudeSDKClient.get_context_usage()` returns a `ContextUsageResponse`, a dict that describes a session's context usage. These questions come up when a Python application feeds that dict into a usage tracker.

**Does the call make API requests of its own?**
Yes. Claude Code assembles the payload by sending several requests to the token-counting API. They never show up in the message stream, so a cost tracker that reads the stream has no record of them. Token counting is not billed on the Anthropic API.

**Can `apiUsage` serve as the session total?**
No. It holds the usage from the latest API response only. The key is optional and its value can be `None`, so read it with `usage.get("apiUsage")`.

**Why is `maxTokens` smaller than the model's context window?**
When an auto-compaction window applies, `maxTokens` reports that lower window. Otherwise it reports the model's context window. The session's current context usage, `totalTokens`, is measured against it.

**Does `rawMaxTokens` give the full window in that case?**
No. Its value equals `maxTokens`.

**Why does `usage["systemTools"]` raise a `KeyError`?**
The keys `systemTools`, `deferredBuiltinTools` and `systemPromptSections` are declared on the type as optional, yet the response does not contain them.

**Which optional keys are worth checking for?**
Besides `apiUsage`, the response may include `autoCompactThreshold`, `slashCommands`, `skills` and `messageBreakdown`. The `skills` key gives skill usage with a frontmatter breakdown, and `messageBreakdown` splits message tokens by type.